As more businesses move AI into production, Anthropic said, they need partners who bring deep technical expertise and have strong support behind them. Its response was a dedicated program intended to let a business deal with an authorized partner it already uses, under an existing contract, in its local language and local currency. That program is the reseller program for the Claude Partner Network, launched in Japan and Korea.